A final rule lands on a policy analyst's desk, and his company keeps dozens of internal policies in a shared folder. He needs to know which of those documents the rule affects and what has to change, without rereading all of them. In the regulatory-legal plugin of Anthropic's claude-for-legal repository, the skill for this job is:

```
/regulatory-legal:policy-diff
```

It diffs, or compares, a regulatory change against the user's policy library, the set of internal policies indexed from the connected folder. The result shows which internal policies the new rule impacts and what needs updating. The plugin's README states that every output is a draft for attorney review, not a legal conclusion, so the analyst passes the comparison to a lawyer who verifies it and decides.